# Worked example: OAuth from a remote host with the MCP Inspector TUI

Priya runs the MCP Inspector's terminal client, the TUI, over SSH on a remote machine. Her browser is on her laptop. The MCP server she wants to test is an HTTP server that requires authorization, and she holds a pre-registered (static) OAuth client for it.

Her first job is the redirect URI. The TUI listens for the OAuth callback at this address by default:

```
http://127.0.0.1:6276/oauth/callback
```

Port 6276 stays constant by design, since a static client, a Client ID Metadata Document (CIMD) or an enterprise-managed identity provider must know the redirect URI ahead of time. Priya registers it once and can reuse it in later sessions. She types `127.0.0.1` rather than `localhost`, because an authorization server requires an exact match and treats the two as different URIs.

Her second job comes from the split setup. The listener lives on the remote host while the browser runs on the laptop, so she forwards the callback port to let the redirect reach the TUI.

Then she selects the server and presses `c`. The server demands authorization, so the TUI begins OAuth by itself and opens the authorization URL in a browser. Once the redirect arrives at the loopback listener, the connection completes, and she does not press `c` again. The same steps apply to an SSE server.

To check the result she opens the Auth tab. It lists the access token's decoded claims: issuer, audience, subject, scopes, issued-at time and expiry relative to now. The TUI does not verify the signature. Had the token been opaque, the tab would have shown the `scope` and `expires_in` values from the token response instead.